**Response streaming in chat applications built on Claude**

A chat application that uses Claude, for example through Google Cloud's Vertex AI, usually has three parts: a client app where the user types, a server that you run, and Claude. In the standard arrangement, the server sends the user's message to Claude and waits for the complete response before passing anything back to the client. A response can take 10-30 seconds to generate, so a person who asks "What is quantum computing?" spends that time looking at a loading spinner, with no feedback that anything is happening.

Response streaming removes this awkward delay. Text appears chunk by chunk as Claude generates it, and the application feels much more responsive.

Once streaming is enabled, Claude immediately returns an initial response, which indicates that it has received the request and is starting to generate text. A series of events follows, each carrying a small piece of the overall answer. For the quantum computing question, the first pieces might be "Quantum", "computing" and "is". All of these events belong to a single request to Claude.

That illustration shows one word per event, but nothing guarantees it. A chunk can hold several words or even complete sentences, and its size depends on how quickly Claude generates that portion of text.

In production, the server typically forwards each chunk to the client application as soon as it arrives, using WebSockets or Server-Sent Events. The user watches the response appear in real time, while the complete conversation history is maintained on the server.